Captions in the Zoom Video SDK for Web are followed through `caption-enable`, `caption-status` and `caption-message`, the three names filed under Transcription. Recording is covered by a pair, `individual-recording-change` and `recording-change`. Messaging falls under Chat, with `chat-privilege-change`, `chat-on-message` and the `chat-file-*-progress` events. These three categories appear in the quick reference table of the Zoom plugin, which is partner-built and kept in Anthropic's knowledge-work-plugins repository.

```javascript
client.on('caption-message', (payload) => { /* handle */ });
```